Per-member `defer_loading` is the only form that client toolsets (`computer_toolset_20260801`, `browser_toolset_20260801`) accept in the Claude Messages API. The property keeps a tool out of the initial system prompt until tool search loads it. Set it inside `configs`, never on the entry, and give all enabled members the same value, because under tool search the toolset loads and expands as one definition. Entry-level or differing values return an `invalid_request_error`. When every enabled member defers, declare a non-deferred tool search tool in the same request, as only that can surface the toolset.